**Asked with an assumption baked in:** As far as I know, the Anthropic Java SDK can only use a globally registered OpenTelemetry tracer provider. I've built an `SdkTracerProvider` for one module and would rather pass it directly. Out of luck?

**Answer:** No, global registration is only one route. A tracer provider, the OpenTelemetry object that spans are created through, can be given to a single client. Call `.tracerProvider(tracerProvider)` on the `OpenTelemetryOptions` builder, then put the built options into the client builder's `.openTelemetry(...)`.

```java
var envOptions = OpenTelemetryOptions.fromEnv();
var client = AnthropicOkHttpClient.builder()
    .fromEnv()
    .openTelemetry(envOptions.toBuilder()
        .tracerProvider(tracerProvider)
        .build())
    .build();
```

Building on `OpenTelemetryOptions.fromEnv()` keeps the options that `fromEnv()` read while the provider is set in code.